**The login URL and paste prompt in a Claude Code dev container**

The login URL shown above the terminal's paste prompt is the fallback for Claude Code's Anthropic sign-in inside a dev container, the isolated Docker environment where Claude Code runs. Use it when no browser opens, or when the browser signs you in and then displays a `localhost` connection error. Copy the URL into your browser and sign in there. The browser shows a code, which you paste into the prompt in the terminal.